# Worked example: choosing review levels for three repositories

A software company keeps three repositories on GitHub: a web app, a collection of internal scripts, and an order-processing service that the business depends on. Its developers use Claude Code through Amazon Bedrock. The engineering lead wants Code Review, the Claude feature that reviews GitHub pull requests, on all three.

**Checking the plan.** Bedrock access is not enough. Code Review requires a Claude organization on a Team or Enterprise plan, and the same rule applies to teams that use Claude Code through Google Cloud's Agent Platform or Microsoft Foundry. The company has a Team plan organization, so it meets this requirement.

**Understanding the options.** A review level sets how thorough each review is. Quick finishes fastest and costs least because it makes a lighter pass. Deep examines a change most thoroughly, runs longest, and costs most. Standard, the default, balances depth, speed, and cost.

**Making the choice.** An Owner or Claude Ship admin selects a single level for the whole organization and can then override it for individual repositories. The company's Owner settles on this arrangement:

| Scope | Level | Reason |
| :- | :- | :- |
| Organization | Standard | Balanced setting for everyday work |
| Web app | No override | The organization level suits it |
| Internal scripts | Quick override | Routine code, so a lighter pass is enough |
| Order-processing service | Deep override | Critical code justifies the time and cost |

The result is that the company pays for the most thorough reviews only in the order-processing repository.